**"Reviewer comments": an example Claude skill**

"Reviewer comments" is one of the well-scoped skills (written instructions Claude opens when a job matches) in Claude Academy's AI Fluency for Scientists (beta) course. It tells Claude:

```
Split this decision letter into a table with one comment per row, word for word, numbered R1.1, R1.2 and so on. Group the comments that ask for the same thing, and mark each one as new analysis, a text change or a rebuttal. Leave an empty column for my response.
```

The comments stay word for word, so you can check them against the letter.